**Is the action link's expiry a Unix timestamp?**

My parser assumed that the expiry on a Claude API user profile action link would be seconds since the epoch, and it's choking. What format is it really, and what does it mean?

**Answer:** It is a string, so an integer parser will fail on it. In the `UserProfileActionURL` object returned by the Claude API's Create Action URL endpoint (`POST /v1/user_profiles/{user_profile_id}/action_urls`), `expires_at` is a date-time in RFC 3339 format:

```json
"expires_at": "2026-03-15T10:15:00Z"
```

The value marks when the URL stops working. Up to that moment, anyone holding the link in the `url` field can open it. Parse the field with an RFC 3339 date-time parser.